Syllable counts are the core of a poetry workshop app, and its developer found an obscure library that does them well. He tells Claude to fetch that library before scanning each poem, and the download never succeeds.

That outcome follows from how the Claude API's code execution tool is built. Its container is cut off from the internet, so packages can't be downloaded at runtime and Claude is limited to the libraries that are pre-installed. Python itself needs no setup, because it ships in the container.

On supported models such as `claude-opus-5-6`, Python work happens in two moves: Claude writes the code to a file using the file operations sub-tool, and then a Bash command runs that file. The fix for this app is to drop the install instruction and ask Claude to write and run the counting logic with what the container already has.